**Self-test: predict what this Claude API PHP code does**

Each question concerns Anthropic's PHP SDK. Decide on an answer before reading the one given.

**1.** What does `$x` hold in `foreach ($client->models->list() as $x)`?

*Answer:* A page. List calls return a page object, and iterating over it yields pages. Individual models come from `pagingEachItem()`.

**2.** A `createStream()` request sets `'streamingTransporter' => new GuzzleClient(['timeout' => 5.0])`, where `GuzzleClient` is `GuzzleHttp\Client`. When does the first output arrive?

*Answer:* Only after the complete response has come in, because `'stream' => true` is missing. The five seconds then cover the entire stream.

**3.** Is `$client->messages->raw->create(model: 'claude-opus-5-6', maxTokens: 1024)` a valid way to get the HTTP response?

*Answer:* No. Methods under `->raw` take one array with camelCase keys:

```php
$client->messages->raw->create([
    'model' => 'claude-opus-5-6',
    'maxTokens' => 1024,
    'messages' => [['role' => 'user', 'content' => 'Hello']],
]);
```

**4.** The Guzzle client passed as `'transporter'` has a 10-second timeout, `'maxRetries'` is untouched, and every attempt times out. How long can the caller wait, and what happens next?

*Answer:* Thirty seconds plus backoff: the default of 2 retries gives three attempts. Then `Anthropic\Core\Exceptions\APIConnectionException` is thrown.

**5.** A key isn't scoped to one workspace, and `anthropic-workspace-id` sits in the client's `extraHeaders`. Do the tool runner and the Managed Agents methods send it?

*Answer:* They don't. Their own `extraHeaders` replace the client's. A middleware that sets the header reaches both.